A new GKE Standard cluster comes with kube-dns plus NodeLocal DNSCache by default, and installing the `cma-sandboxes` chart for Claude Managed Agents (beta) there requires an IP address. Run `kubectl -n kube-system get svc kube-dns-upstream -o jsonpath='{.spec.clusterIP}'` and put the output in the values file:

```yaml
gke: {dns: nodeLocalCache, kubeDnsUpstreamIP: <address>}
```

An Autopilot cluster, or any cluster on Cloud DNS for GKE with or without the cache, takes a shorter entry instead:

```yaml
gke: {dns: cloudDns}
```